A genealogy research helper on the Claude API searches the web for old ship manifests. Occasionally a response stops partway, with `stop_reason` set to `pause_turn`, and the developer's code nudges it along by adding a user message that says "go on." That request fails with `was found without a corresponding ... block`.

The paused response holds a server tool call that is still waiting to run: its `server_tool_use` block has no result block yet. The error means that the follow-up request keeps the tool from running. When the error message doesn't say that the tool is missing from the request, and the previous `stop_reason` was `pause_turn`, the cause is the added user message. Remove "go on" so that the request ends with the paused response as an `assistant` message.